**Our service calls Claude through Claude Models on Google Cloud (Anthropic managed). Is the automatic model switch after a refusal available there, and will it also rescue us from other failures?**

It is available there, in beta, as it is on the Claude API. The feature is called server-side fallback. Turning it on takes two things on a `beta/messages/create` request: the beta header `server-side-fallback-2026-07-01` and the `fallbacks` field.

```json
"fallbacks": "default"
```

Sending only the header does nothing, because a request that omits `fallbacks` never moves to another model. As for other failures, the answer is no. A refusal from a safety classifier is the single event that sets off a fallback, so plan separately for anything else that can go wrong with a request.